A retail chain's nightly export of a large Claude Enterprise team keeps coming up short. The developer's loop asks for 100 people at a time and quits as soon as a batch holds fewer than 100, assuming it has reached the end.

That stopping rule fails for the Admin API endpoint `GET /v1/organizations/rbac_groups/{rbac_group_id}/members`, which lists a group's members. It returns only current members of the enterprise's organizations, so a page might contain fewer than `limit` entries while `has_more` is still `true`. A short page says nothing about whether the list is finished.

The fix is to test the response's `has_more` field and ignore the count of entries in `data`. The loop keeps fetching while `has_more` is `true` and stops when it is `false`. The export's key needs the `read:rbac_groups` scope.